**File returns 404 but I can't find a `claude_file_deleted` event. Where did it go?**

*I'm reconciling `claude_file_...` IDs against the Compliance API's Activity Feed and some missing files have no delete record at all.*

Checking recent `claude_file_uploaded` and `claude_file_deleted` activities is the right start, but there is one more place to look. A file removed as part of deleting its chat gets no `claude_file_deleted` activity of its own. Look for a `claude_chat_deleted` activity on the chat the file was attached to.

All three strings are values you can pass to the Activity Feed's `activity_types[]` filter on `GET /v1/compliance/activities`. Even the chat event can be absent: a chat deleted by your organization's retention policy produces no `claude_chat_deleted` activity.